**Q: We have several agents messaging each other in one Managed Agents session on Amazon Bedrock. Which events let us trace who sent something and where it arrived?**

Two event types in the beta List Events (Amazon Bedrock) response cover agent-to-agent messages, one for each side.

`agent.thread_message_sent` belongs to the sender. It is an observability event, emitted to the sender's output stream when the message is sent. `agent.thread_message_received` belongs to the recipient. It is a delivery event, written to the target thread's input stream when the message arrives.

Both values are accepted by the `types[]` filter. This request lists only the deliveries, in the default chronological order:

```http
GET /anthropic/v1/sessions/{session_id}/events?types[]=agent.thread_message_received
```